Grounding, presentation, and cart and checkout semantics come into play on most conversation turns, and rules of that kind are written into the system prompt instead of being packaged as skills. Other guidance arrives on demand through five skills: customer care, memory and personalization, planning toward a goal, purchase research, and search and discovery. The agent organized this way is the customer-facing shopping agent of Claude for commerce, the open-source blueprint for commerce agents on Claude.